**`403` on real Claude Code sessions while short tests pass**

Short test requests to the gateway succeed, yet real Claude Code sessions come back with `403`. This pattern is what a web application firewall (WAF) produces when it sits in front of an LLM gateway and inspects request bodies. The source code and XML-style tags in Claude Code prompts trigger its cross-site-scripting body rules. The fix is one of the gateway requirements for Claude Code: exempt the path from request-body WAF inspection.